To bring an MCP App view (a rendered instance of the app's UI) back into the conversation in Claude, the view asks for the display mode that Claude uses for views in the conversation. The view has to support that mode. The return can be blocked: a view in the side panel is refused for as long as an approval prompt or a sign-in prompt is open, and a refused view doesn't move. The mode is `inline`, and the view's script requests it from its `App` instance, `app`, with the MCP Apps SDK's `requestDisplayMode` method, shown in TypeScript:

```ts
const result = await app.requestDisplayMode({ mode: "inline" });
```